**Q: Who can get the Compliance API for Claude? I assumed it was a limited preview, or else that every Enterprise org had it.**

Neither assumption is quite right. The Compliance API, which is the record of conversation content for Claude, is generally available. For Claude chat, that availability covers Enterprise plans with one exclusion: Public Sector organizations. It is also generally available for Claude Platform customers.

So an Enterprise organization outside the Public Sector can use it for Claude chat, where it carries activity feed events, chat data, and file content. The Primary Owner enables it. The help center's Compliance API article links to the setup documentation on Claude Platform Docs.